**I remember Claude Code getting stuck on "Request too large" every single turn once images piled up. Was that a version thing?**

Yes. Before v2.1.212, a Claude Code conversation with enough accumulated images failed on every turn with this message:

```text
Request too large (max 32MB). Double press esc to go back and try with a smaller file.
```

A second change concerned the advice in the error. Before v2.1.229, Claude Code showed the attachment advice for every rejection over the API's 32MB request limit, even when compacting couldn't help. Now, when a request goes straight to the Claude API and the messages alone are over the limit, the error says `compacting cannot make it fit`. Through a proxy, gateway, or cloud provider, the general message still appears.